The **Keys** section of the claude.ai API settings page is where a Claude Enterprise organization makes an Enterprise Admin API key. Reach it at https://claude.ai/admin-settings/api-access, or choose **API** under **Organization settings**. Click **Create key**, give the key a name, select its scopes, and click **Create**. A key that includes the `delete:compliance_user_data` scope needs one more click, on **Confirm and create key**.